A cloud engineer at a food distributor has started hand-writing templates for a bucket, a key, and cross-account access, all to support safeguards on an internal recall-tracking assistant.

The Claude Console supplies that part. For Enterprise Frontier Safeguards (EFS), a beta feature on Claude Platform on AWS, a cloud admin runs a setup file from the Claude Console that creates the Amazon S3 bucket and a key and gives Anthropic access. The work then passes to an Organization Admin, who connects the bucket in the Claude Console, turns on EFS for each workspace, and attaches any key. Attaching a customer-managed key is optional and permanent. The engineer sets the templates aside, runs the setup file, and hands off to the distributor's Organization Admin.